Scopes in Claude Tag are the three levels at which a bundle, a set of access that Claude uses in Slack, can apply. Each scope has its own page on the **Channels** tab under **Claude's access** at `claude.ai/admin-settings/claude-tag`. The **Slack** page covers every connected Slack workspace and channel. A workspace's page covers all channels in that one workspace. A channel's page covers a single channel, whether public or private.